# Checklist before publishing a new route on a Claude Enterprise MCP tunnel

A route tells an MCP tunnel's proxy which internal URL to send requests to. Its name is the subdomain of the connector URL that people add in claude.ai. Settle these points before sharing that URL. On a research preview tunnel in claude.ai, they apply only from release 3.0.0.

- [ ] **The name uses hyphens.** Choose `docs-mcp` over `docs_mcp`. Wildcard certificates don't cover underscores, so every request to an underscored route leaves `tls handshake failed` in the proxy's log.
- [ ] **The name is final.** A later rename alters the connector URL. Fixing an underscore afterward means renaming the route, applying the configuration change, and adding the connector again at its new address.
- [ ] **The server accepts the internal host and port.** Requests arrive with a `Host` header built from the route's internal URL, for example `docs-mcp.example.corp:8080`. Put that value in the server's allowed hosts, or the server answers 421.
- [ ] **The server knows its public hostname.** If it builds its public URL from `Host` or from forwarding headers, write the tunnel hostname into its configuration. `Host` carries the internal address, and the proxy removes forwarding headers.
- [ ] **Helm egress covers every server.** With the chart's egress policy on, the new server belongs in the top-level value `networkPolicy.egress.mcpServers`. Look at the list first. While it is empty, a default rule allows all pods in the release's namespace, and the first entry ends that rule, so enter your other MCP servers at the same time.

Finish by testing the tunnel with a tool call.